**Reading a huge diff in my terminal is painful. Do I have to start a fresh Claude Code session in the Desktop app to look at it properly?**

There's no need to start over. Run this command in your current Claude Code terminal session:

```text
/desktop
```

It continues that same session in the Desktop app, the standalone application for running Claude Code outside your IDE or terminal, where you can review diffs visually. Be aware that the `/desktop` command requires a supported platform and sign-in.